**Claude Team plan for one person?**

Solo consultant here. Can I buy a Claude Team plan just for myself, and do I have to commit to a full year?

A Team plan won't fit one person: it needs at least two members and isn't meant for individual use. Claude's individual plans are Free, Pro and Max. If you bring on a second person and go ahead with Team, annual billing isn't your only choice, because sign-up lets you pick either monthly or annual billing. Keep in mind that whoever creates the Team account must use a business email address rather than a public domain like @gmail.com.